Zero data retention (ZDR) eligibility is the exception to a requirement that Claude Opus 5.6 otherwise places on every organization: 30-day data retention. Claude Opus 5.6 is a Covered Model. The models that code migrates from are not, namely Claude Opus 5.5, 5, 4.8, 4.7, 4.6, 4.5 and 4.1 and Claude Sonnet 5.6, 5.5 and 5. On the Claude API, a request to `claude-opus-5-6` that fails to meet the retention requirement returns a 400 error.